How large does an incident triage reference become over time? Anthropic's On-Call Kit illustrates two stages with its example files. After a few weeks, a reference has a medium shape, as seen in `test-failures.md` and its siblings. After a quarter's worth of incidents has built up, it resembles `deploy-rollout.md`. The kit calls this progression a growth gradient, and the files that display it are in `skills/triage/references` of the anthropics/oncall-kit repository.